**What the load-test JSON contains**

Hana is designing a small database table to record how her library-catalog MCP server copes with heavy traffic each week. She needs to know which numbers she will have.

A load test in the MCP Inspector (`--method tools/call --load` in the CLI) ends with a JSON summary that supplies them. The run's setup appears as `tool`, `concurrency` and `durationMs`. The counts are `requests`, `ok`, `toolErrors` and `errors`, with `errorRate` beside them. Timing and rates come as `elapsedMs`, `throughput` and `okThroughput`, and message tallies as `errorMessages` and `toolErrorMessages`. Two latency objects, `latencyMs` and `errorLatencyMs`, hold the same eight keys, and either object is `null` when it has no calls:

```json
"latencyMs": {
  "min": 2.1, "mean": 14.5, "p50": 12.9, "p90": 22.4,
  "p95": 30.7, "p99": 61.3, "p999": 140.2, "max": 212.8
}
```